A procurement analyst is drafting a side-by-side trial of AI vendors and wonders whether other regulated companies ran one before signing. League, which builds software for health plans and providers, did not. Asked in Anthropic's customer Q&A whether League evaluated Claude against what it was already using, AVP of AI Transformation Signy Roland said, "There was no eval." After Opus 4.5 came out in December, she said, League realized it needed to have it and was willing to commit to a minimum spend, "which we blew through very quickly." What remained was getting it into people's hands and making sure they were actually using it. Roland described it as the one League knew would make a huge difference that year.